**Where exactly does the AI's job end at checkout? I'm new to Claude for commerce and pictured the agent completing the purchase.**

Its job ends one step short of the purchase. The shopping agent in the open-source Claude for commerce blueprint fills the cart and hands off to your checkout, and it does not place the order. Checkout stages a summary, and the customer confirms that summary in your app. Stores with a hosted checkout follow a slightly different path: your back end returns the checkout URL, and the host renders it directly without passing it through the model. The model therefore never handles that link.